Getting plugins running for a Claude Team or Enterprise organization takes the owner role and two switches. Plugins depend on Cloud code execution and file creation, so that comes first; the Skills switch, labeled Plugins from November 30, 2026, comes second. The owner starts from Organization settings > Library > Policy. Enabling these features doesn't extend BAA coverage: under the HIPAA configuration, plugins, skills, and connectors remain uncovered, and protected health information (PHI) has to be kept away from them.